A diabetes investigator worries that patients who skip most of their pills will hide the true effect of the medicine. He wants a second look at the results that covers only people who actually followed the regimen. Section 9.3 of the clinical trial protocol template in the clinical-trial-protocol skill, found in Anthropic's anthropics/healthcare repository, describes such a group: the Per-Protocol Analysis Dataset.

The template defines it as a subset of the full analysis set, the Intention-to-Treat (ITT) set of all randomized participants. It contains those who complied with the protocol sufficiently that their data would be likely to represent the effects of the study intervention according to the underlying scientific model. As an example, the template offers "participants who took at least 80% of study intervention for 80% of the days within the maintenance period." The investigator can adopt that threshold or state his own.